A freelancer who handles advertising for three local restaurants has no data specialist to call, and she usually notices problems only at month's end or when an owner complains. Supermetrics reported, in Anthropic's case study, how work changed for customers using its Claude connector. Pacing checks arrived daily in Slack in place of a monthly scramble. Anomaly alerts caught a drop in click-through before a client asked about it. Teams that had optimized weekly moved to optimizing daily, which freed time for strategy and creative work. For someone in her position, Supermetrics added that solo marketers and small teams, who never had a data specialist, got the same capabilities as everyone else.